**How `expires_in` controls access token caching in Claude Tag**

`expires_in`, the lifetime in seconds that your authorization server returns with an access token, determines whether Claude Tag caches that token. Values from 5 minutes to 1 day, both ends included, are cached. Claude reuses a cached token until about 5 minutes before it expires; a token shorter than 10 minutes is reused until half its lifetime has passed. When the value falls outside that range or is missing, nothing is cached, and Claude exchanges a new token on every request to your APIs.